`depth` is a field in the work queue statistics of a self-hosted Claude Managed Agents environment (beta), returned by `GET /v1/environments/{environment_id}/work/stats`. It counts the work items that are waiting for a worker to claim them. The value serves two operational purposes: scaling your worker fleet and alerting on backlog. The Go and C# SDKs spell the field `Depth`.